A print shop runs its job-quoting agent on hardware in the back office. This morning the worker process picked up a job, hit an error while mounting the agent's memory store, and gave up. The session has shown `idle` ever since, and the developer is about to discard it and start over.

A smaller step exists. On Claude Managed Agents (beta), when a worker in a self-hosted environment fails the work item it claimed, the session sits `idle`. Sending `user.interrupt` re-queues that work, and the next worker claim retries it. With the Python SDK:

```python
client.beta.sessions.events.send(
    session.id,
    events=[{"type": "user.interrupt"}],
)
```

This is an exception to the usual pattern, in which interrupting a thread idle with `end_turn` or `budget_reached` does nothing. Sent without `session_thread_id`, as here, the interrupt applies to every non-archived thread in the session.